**For my context breakdown chart I'm doing `if (row.name === "Messages")` and so on to sort rows into buckets. Good approach?**

Switch to `kind` for that. In the TypeScript Agent SDK, each row of the `/context` usage-by-category breakdown is an `SDKContextUsageCategory`:

```typescript
type SDKContextUsageCategory = {
  name: string;
  tokens: number;
  kind: "used" | "free" | "buffer" | "deferred";
};
```

`name` is the display name as `/context` prints it, `Messages` being one example, so it works as a label. Classification should rely on `kind`, which says what the row represents. Also make sure your chart handles empty rows, since `tokens` can be zero.